A backend developer in Kraków would rather dictate to Claude Code in Polish than in English, and his colleague in Athens asks the same about Greek. Both languages are covered as of Claude Code 2.1.69, which added voice speech-to-text (STT) support for 10 new languages and brought the total to 20. The ten additions were Russian, Polish, Turkish, Dutch, Ukrainian, Greek, Czech, Danish, Swedish and Norwegian. A teammate who speaks Dutch or Swedish finds their language in the same list. To use voice input in any of these ten, the developers need version 2.1.69 or later, since that release introduced them.